`ReadAsStream()` turns the result of `client.Files.Download` into a stream that C# code can copy to disk. For the output files of a Claude Managed Agents session (beta), it comes at the end of a loop that lists the session's files, skips those that can't be downloaded, and names each local file by its ID:

```csharp
var outDir = Directory.CreateDirectory(Path.Combine("session_files", session.ID));
var files = await client.Beta.Files.List(new() { ScopeID = session.ID, Betas = ["managed-agents-2026-04-01"] });
await foreach (var file in files.Paginate())
{
    if (file.Downloadable != true) continue;
    using var download = await client.Files.Download(file.ID);
    await using var target = File.Create(Path.Combine(outDir.FullName, file.ID));
    await (await download.ReadAsStream()).CopyToAsync(target);
}
```